# How to leave INSERT mode with `jj` in Claude Code's vim editor mode

Claude Code has a vim editor mode, active when the `editorMode` setting is `"vim"`. If you prefer a quick two-key sequence to reaching for the Escape key, the `vimInsertModeRemaps` setting maps that sequence to Escape while you are in INSERT mode. The key is unset by default, so no sequence is remapped until you add one.

**1. Confirm that vim mode is on.** `vimInsertModeRemaps` has no effect unless `editorMode` is `"vim"`.

**2. Open your user settings file.** That file is `~/.claude/settings.json`. The key is accepted only in user settings or in managed settings, which are the settings your organization deploys. The project file `.claude/settings.json` and the local file `.claude/settings.local.json` are outside its scope, so a repository can't remap your keystrokes.

**3. Add the mapping.**

```json
{
  "vimInsertModeRemaps": {
    "jj": "<Esc>"
  }
}
```

With this in place, typing `j` and then `j` again in INSERT mode acts as Escape.

**4. Check each entry against the two rules.** The value is an object, and each entry has to satisfy both of these:

- The key is exactly two printable characters typed in sequence. `"jj"` and `"jk"` qualify, while a single character such as `"j"` or three characters such as `"jjj"` do not.
- The target is `"<Esc>"`. No other target is supported, so the setting can't bind a sequence to a different key or command.

Claude Code ignores any entry that breaks either rule. When a mapping doesn't fire, count the characters in its key, compare the target with `"<Esc>"`, and check which file holds the setting.